**Turning a raw commit list into readable release notes**

Converting a list of commits into notes for users takes four moves in an example from the claude-code-setup plugin's skills reference. Claude is told to sort the commits into groups by type, such as feat, fix and docs, and to describe each change in user-friendly terms. Breaking changes are to be highlighted, and the finished result is to be formatted as markdown. These directions form the body of the example custom skill named `release-notes`, which is published in the anthropics/claude-plugins-official repository.